Coordinators and clients that pin an agent's old version need their own update after a risk detection fix in Claude Managed Agents. Once the administrator has changed the flagged agent, for example by turning off tools that it doesn't need, any coordinator or client pinned to the earlier version should be updated too. This belongs to the same step as updating the agent's existing sessions.